To see exactly which actions and conditions each role gets in an Amazon S3 setup for Enterprise Frontier Safeguards (EFS, in beta) customer-owned storage, open the setup file itself. Every role's complete policy is written there, which is why the file should be reviewed before it is run. It comes as a CloudFormation template or a Terraform file, and you get it in the Claude Console from the step named **Create in AWS**.